An engineering manager at a small travel-booking company leads six developers with settled habits and a busy release schedule. He is curious about AI help with coding but does not want to overturn how the team works, and he asks whether adoption must happen all at once.

Anthropic's answer, in the FAQ of "How to scale agentic coding across your engineering organization," is that it can be gradual. Claude Code, Anthropic's agentic coding tool, understands a codebase, edits files and runs commands. It integrates with existing development workflows through terminal integration. Anthropic says teams can incorporate it into their current practices step by step, starting with specific tasks like testing or documentation before expanding to complete feature development. His team could therefore begin by using Claude Code for tests or docs and move to whole features later.